The Management Case is the first scenario in Phase 4 of the datapack-builder skill, from the investment-banking plugin in Anthropic's financial-services repository; Phase 4 applies if projections are included. It presents the company's projections as provided in source materials, clearly labeled "Management Case." Building it means extracting all management assumptions, documenting growth rates, margin expansion and capital requirements, and noting key drivers and sensitivities. Any "hockey stick" inflections that require skepticism are flagged.